**The user cancelled right after I queued a progress update, and Claude hasn't responded to it yet. Where does the `failed` result go?**

Normally, you end an async tool call early on the Claude API by adding the `failed` result to `messages`. Your case is the exception. When no response from Claude follows the call's last result in `messages`, replace that last result rather than adding a second one, because a message can hold only one result per call.

The block that you're replacing is a progress update (a late result with `"status": "running"`), so copy its output into the new result, or the output is lost. For example, "Job 12: 120 of 228 tests done so far. FAILED test_login" stays in `content`, followed by the closing text that says the call was stopped.